Michael Carpenter, the Twilio product director who built the Feature Factory with Claude Code, said that Claude's pushback surprised him. The moments that mattered most, in his account, were those when Claude said "this approach has three problems" and followed with evidence from the codebase, or caught something he had missed. One such catch was a check that tested whether a property existed when the property was always present, so its value needed checking instead. Carpenter said this was not autocomplete but "a colleague with perfect memory and infinite patience."